# Briefing: Anthropic's On-Demand Webinar on Agent Skills

**Title.** "Agent Skills: Transform Claude from Assistant to Specialized Agent"

**Availability and format.** Anthropic offers the session on demand and describes it as a technical deep dive.

**Speaker.** Marius Buleandra presents the webinar. He works on Anthropic's Applied AI team and is a former YC founder.

**Subject.** The topic is Agent Skills, reusable Skills for Claude that encode an organization's workflows and expertise.

**Architecture coverage.** One part of the session explains how Skills work under the hood. Its range runs from Claude's VM (virtual machine) environment to skill loading and execution patterns.

**Demonstrations.** Viewers see live demonstrations of two kinds of skill in action: pre-built skills and custom skills. The demos include document creation and custom workflow automation.

**Building guidance.** For viewers who want skills of their own, the webinar provides hands-on guidance covering three routes to creating a custom Skill:

- the Skill Creator
- the API
- Claude Code

Alongside those routes, it gives best practices in three areas, namely scope, examples and composition.

**What a viewer can expect.** The session combines an explanation of the architecture behind Skills, live demos of skills at work, and instruction from Buleandra on how to build custom ones.